# Frequently asked questions about threshold compaction

Threshold compaction is a Claude Platform feature in which the API summarizes older conversation context automatically, partway through an ordinary request, once the input reaches a set size.

**Can a less expensive model write the summary?**
No. Whichever model the request names also does the summarizing. A request sent to `claude-opus-5-6` gets a summary written by Claude Opus 5.6, and no setting hands that step to a second model.

**How large does a conversation get before the Messages API compacts it?**
Compaction begins when input tokens reach the trigger. With no trigger configured, that point is 150,000 tokens. A custom trigger is allowed, but 50,000 is the lowest value it can take.

**Does a Managed Agents session need compaction switched on?**
It doesn't. Managed Agents always compacts the session's conversation history so that it fits the context window. Every compaction produces an `agent.thread_context_compacted` event.

**Is Claude Haiku 4.5 supported?**
Only in Managed Agents, on the Claude API, Claude Platform on AWS and Claude Models on Google Cloud (Anthropic managed). Messages API threshold compaction doesn't cover Claude Haiku 4.5. On each of those three platforms, the Managed Agents model list equals the Messages API list with Claude Haiku 4.5 added.

**What is the release and data handling status?**
The feature is in beta and is limited to select models. It is eligible for zero data retention, although restrictions apply to Covered Models. It is not eligible for HIPAA.